**Q: Anthropic already filters out prompt injection in Cowork, right? I told our Enterprise security team it was a solved problem.**

That overstates it, and your security team should get a correction. Anthropic has implemented safety measures for Cowork, and they include model training and content classifiers. Even with those measures, the risk of prompt injection attacks in Cowork is non-zero on Team and Enterprise plans alike. The exposure comes from Cowork's agentic nature and its access to the internet. Members therefore still have four jobs: avoid granting access to files with sensitive information, monitor Claude for suspicious actions, limit browser and web access to trusted sources, and report suspicious behavior immediately.